**A spreadsheet estimate for a podcast research assistant**

To plan capacity, the developer of a podcast research assistant keeps a spreadsheet that adds up transcript length, instructions, and Claude's answers. It also assumes that cached transcripts stay cached throughout a session. After the developer turns on Claude's reasoning, the spreadsheet has no column for it.

Thinking on the Claude API touches both halves of that estimate. First, thinking counts against the context window, under rules that Anthropic documents, so the spreadsheet needs to account for it by those rules. Second, thinking is tied to prompt caching: certain changes invalidate the prompt cache, so the assumption that transcripts remain cached has to be compared with the list of what invalidates it. Which earlier thinking blocks are kept also differs by model, so the estimate should be made for the specific model in use. The Thinking context and caching reference covers all three topics.